**`replay-user-messages` in the Claude Agent SDK**

`replay-user-messages` is an extra argument that makes user message UUIDs arrive in the Claude Agent SDK's response stream. File checkpointing, the feature that restores files an agent changed, uses those UUIDs as restore points, so the argument is required in order to capture them. It takes an empty value in both languages:

```python
extra_args={"replay-user-messages": None}
```

```typescript
extraArgs: { "replay-user-messages": null }
```

Each prompt that starts a turn is a checkpoint. A user message that carries a tool result is not one, so its UUID can't be used for rewinding.